The Helium 10 plugin for Claude lists profit-and-loss tools at two levels. Its account-level tools are `get_account_profit_and_loss_breakdown`, `get_account_profit_and_loss_breakdown_series`, `get_account_profit_and_loss_summary` and `get_account_profit_and_loss_summary_series`. Its product-level tools are `get_product_profit_and_loss_breakdown`, `get_product_profit_and_loss_breakdown_series` and `get_product_profit_and_loss_summary`. The plugin's Claude marketplace listing names profitability analysis as one of its uses and requires an active Helium 10 Diamond plan.